**`fallbacks` and `speed` block a move to batch processing**

`fallbacks` and `speed` are request fields, named `Fallbacks` and `Speed` in the C# and Go SDKs. In the Resumable Messages beta on the Claude API, a turn that sets either one can't move to a Message Batch. This is firmer than the general caution about switching endpoints, where a move between a batch and `/v1/messages` might fail. For these turns the move into a batch isn't possible, so they're resumed where they paused.